**Claude Approvals check on GitHub pull requests**

Claude Approvals adds a check named **Claude Approvals** to each GitHub pull request that it evaluates. The check reports who still has to approve the pull request, and it works this out from a policy file stored in the repository, `.claude/approvals.yml`. On a branch that requires the check, GitHub can block the merge until the check passes. That blocking applies only where the branch requires the check.